**Can I loosen or switch off the "no data" cutoff on a streaming response in the Anthropic Java SDK?**

Yes to both. By default, once a stream has started, the Anthropic Java SDK fails it if 5 minutes go by without any data arriving. To allow longer silences, build a `Timeout` with a larger read limit and pass it as the `timeout` of the streaming request:

```java
Timeout.builder().read(Duration.ofMinutes(15)).build()
```

That example permits 15 minutes of quiet. To remove the limit altogether, give `read` the value `Duration.ZERO`, which means no limit. This idle limit is distinct from a whole-request timeout such as `Duration.ofSeconds(30)`, which ends any stream that outlasts it.